Team expense requests and the debit, virtual, and flash cards in a Qonto business account can be handled from Claude. Claude manages these cards and deals with these requests after the user connects the account. The connection that makes this possible is Qonto MCP, offered through the Qonto listing in the Claude marketplace.